Much like human organizations, "groups of agents can accomplish far more" than individuals. From that premise follows the claim that, once intelligence reaches a certain threshold, "multi-agent systems become a vital way to scale performance." Multi-agent systems are setups in which several specialized AI agents share a task. The argument is Anthropic's, presented as a key insight in its guide "Building Effective AI Agents."